**Finding context compaction in a Claude trace**

To see whether the Claude API compacted the context during a request or turn, open the OpenTelemetry trace and look beneath the span for that request or turn. Compaction in a Messages API call shows up under `anthropic.messages.create`, while compaction in a Managed Agents turn shows up under `anthropic.session.turn`. In both cases the child to look for is named `anthropic.compaction`. It comes from the API rather than the Anthropic SDK and has the kind `INTERNAL`.